`claude-haiku-4-5-20251001` is the recommended successor to the Haiku model that was retired from the Claude API on February 19, 2026. Developers had received the deprecation notice on December 19, 2025. The retired model is Claude Haiku 3.5, and its ID, `claude-3-5-haiku-20241022`, is the string to find and replace, since calls that use it now fail.